An agency maintains an older hotel-booking site pinned to Ruby 3.1 and wants an agent to fix bugs in it. On the first run, `ruby` turns out to be 3.3, and a developer begins writing steps to compile the older release. Claude Managed Agents (beta) cloud sandboxes make that unnecessary. In a `cloud` environment, Ruby 3.1, 3.2 and 3.3 are installed together, and 3.3 is the default that the `ruby` command runs.

To work on the booking site, the agent switches its current shell by sourcing the `use-ruby-*` script for the version it needs. These scripts are on `PATH`, so no directory has to be looked up first. The change affects that shell, which is where the agent should then run the site's tests. Bundler and RubyGems are included for managing gems.